Claude has launched a test run, has nothing else to do, and calls only `wait`. Anthropic's example Python loop for async tools on the Claude Messages API checks whether any slow call is still marked `running`. If none is, the loop responds at once. If one is, the loop sends nothing until some running call completes or its time limit expires, and then one message carries both the answer to `wait` and the late results, which are the slow calls' outcomes. This delay is called holding the wait call.